**Auto-submitting a first user turn in the Claude Agent SDK**

An agent definition can carry text that becomes the opening user turn automatically. This happens only when the agent is the main thread agent. The field that holds the text is `initialPrompt` in `AgentDefinition`. Do not rely on it to brief a subagent: when the main agent invokes this definition as a subagent, `initialPrompt` has no effect. The Python SDK keeps the camelCase name.

```python
from claude_agent_sdk import AgentDefinition

agent = AgentDefinition(
    description="Runs and analyzes test suites.",
    prompt="You are a test execution specialist.",
    initialPrompt="Run the tests and report failures.",
)
```